# Action URLs for User Profiles in the Claude API

An Action URL in the Claude API is a link tied to a user profile. The operation that produces one is called Create Action URL, and the link it creates sends the profile's end customer to the Verification Portal. The operation uses the POST method, and the profile is identified in the path by the `user_profile_id` parameter:

```
POST /v1/user_profiles/{user_profile_id}/action_urls
```

What the person does after opening the link is described by a type named `UserProfileAction`. It represents the action that the person who opens the URL takes, and it is discriminated by `type`, meaning that the value of the `type` field identifies which kind of action an object describes. The type is defined as follows:

```
UserProfileAction = UserProfileEnrollEndUserAction
```

That definition names one member, the `UserProfileEnrollEndUserAction` object. Its meaning is that the end-user that the profile represents enrolls in a program, and it is recognized by this field and value:

```
type: "enroll_end_user"
```

Three things therefore fit together in this part of the Claude API. The `user_profile_id` in the path says which profile the link is for, the Verification Portal is where the link sends that profile's end customer, and the `type` value `"enroll_end_user"` marks the action as enrollment in a program by the end-user behind the profile.